A crossword publisher has two jobs in mind. One is quick: an editor clicks a button and gets alternative clues for a word. The other is a longer, multi-step job in which an agent works through a puzzle archive inside a sandbox. The lead developer assumes that these need two vendors, one for the model and one to host the agent.

The Claude API at `https://api.anthropic.com` covers both. It lets a developer's own code use Claude models directly, and it also gives that code access to Claude Managed Agents, Anthropic's managed agent infrastructure.

The clue button is direct model access: the code sends messages to Claude through the Messages API (`POST /v1/messages`). The archive job suits Claude Managed Agents, where agent sessions run in managed cloud sandboxes. The code starts one through the Sessions API (`POST /v1/sessions`), which is in beta along with the Agents and Environments APIs.